Wrong answers are costly for a home appliance maker whose support agent fields warranty questions all day. To be safe, a developer proposes grading each reply against a rubric, adding a second agent to double-check it, and having the client re-ask when in doubt.

For Claude Managed Agents (beta), the guidance points the other way. Conversational sessions, and agents that answer a stream of questions or requests (Q&A, support, a solver), use plain `user.message` events. They get no outcome per answer, no checker agents and no client re-check loop, however much accuracy matters.

An outcome, started with `user.define_outcome`, is an iterate -> grade -> revise loop meant for a session whose job is one deliverable, such as a report or dataset. A warranty reply is a short answer, so each customer question goes in as a `user.message`.